**Seeding the outline builder when a student has no outlines**

`/law-student:outline-builder` in Anthropic's claude-for-legal law-student plugin draws on a student's outline format and depth, which it normally gets from uploaded outlines. When none are shared at setup, Claude is instructed to propose drafting a skeleton outline instead, covering the subject the student avoids most and following the format the student described. The student can edit that skeleton, and later runs of the builder start from it. This step closes the materials intake of `/law-student:cold-start-interview`.